**Q: Which plans get Cowork's OpenTelemetry export? And does the desktop app version matter?**

Cowork monitoring, which sends usage and activity events to your collector through OpenTelemetry (OTel), is available on two plans: Team and Enterprise. The app version matters for sessions that run on a user's computer. Those sessions need Claude desktop app version 1.1.4173 or later for OTel monitoring to work. If your organization is on a qualifying plan but some employees' local Cowork sessions aren't appearing in your collector, checking whether their desktop app is older than 1.1.4173 is a sensible first step.